**IP allowlist and allowed websites in Claude Tag**

An IP allowlist and allowed websites guard the same boundary between Claude Tag and a connected service, from opposite sides. The IP allowlist lives on the service, is configured by the organization's team, and decides which networks may reach that service. Allowed websites is a setting on the connection in Claude, configured by the admin, and it decides which hosts a credential may be sent to.